Each morning Delphine, a property manager, copies new maintenance requests from one website into a form on another. The clicks never change, yet her written explanation of them keeps growing longer and less clear. She would rather just show the routine once.

Claude in Chrome supports this through workflow recording: she performs the steps herself while recording, and Claude learns to repeat them. It suits repetitive browser tasks that follow the same pattern each time.

Recording exists only in the classic side panel, the earlier version of the panel. It isn't available when the side panel runs as a Claude Cowork session. If Delphine's panel is the Cowork one, she opens it in Chrome, clicks the three dots in the upper right corner, and selects "Switch back to classic" before she records.